Rosalind's risk note for her greenhouse-monitoring dashboard project says, "One AI agent may run shell commands on my workstation." She wrote it before trying a sample script that splits reviews among helpers, and the count is wrong.

In Anthropic's orchestration mode example, a Python program for the Claude API using `claude-opus-5-6`, the main agent's Workflow tool fans work out to subagents that run in parallel. One constant caps how many are active at the same time:

```python
MAX_CONCURRENT = 10
```

Those agents all execute model-written commands directly on the local machine through a bash tool that has no sandbox. The exposure therefore comes from several agents acting simultaneously, not from one. Rosalind should correct her note, run the script only in a directory and environment she is comfortable exposing, and add sandboxing before adapting it for anything beyond local experimentation.